Only one person has ever used the incident write-up instructions at a cloud monitoring startup: the engineer who wrote them. He phrases requests the same way each time, and Claude's results suit him.

The instructions are an Agent Skill, a `SKILL.md` that Claude reads when the Skill becomes relevant to a task. His own usage patterns have gaps that he cannot see alone, and team feedback is the way to find them. He shares the Skill with teammates and observes how they use it. He then asks three questions:

- Does the Skill activate when expected?
- Are the instructions clear?
- What's missing?

Finally, he incorporates the answers into the Skill. If a colleague who says "postmortem" instead of "incident write-up" reports that the Skill never activated, that is a gap to address in the next revision.